Every night, Tomás, a data engineer at an insurance broker, submits claims summaries to Claude in bulk through the Message Batches API. His pre-run check downloads all of the organization's limits and loops through them to find the one that concerns bulk jobs.

The loop is unnecessary. The Claude API endpoint `GET /v1/organizations/rate_limits` takes an optional `group_type` query parameter that filters entries by group type. It accepts six values: `batch`, `files`, `model_group`, `skills`, `token_count` and `web_search`. For the Message Batches API, Tomás passes `batch`:

```bash
curl "https://api.anthropic.com/v1/organizations/rate_limits?group_type=batch" \
    -H 'anthropic-version: 2026-10-21' \
    -H "Authorization: Bearer $ANTHROPIC_API_KEY"
```

If he later wants only the limits for model families, he changes the value to `model_group`.